`BetaAnalyticsCoreCodeMetrics`, `BetaAnalyticsCoworkMetrics` and `BetaAnalyticsDesignMetrics` are three object types in the beta organization Analytics API of the Claude platform. Each one reports activity for a single user on a given day. The first carries core Claude Code activity metrics, the second carries Cowork activity metrics, and the third carries Claude Design activity metrics.

```
BetaAnalyticsCoreCodeMetrics object
BetaAnalyticsCoworkMetrics object
BetaAnalyticsDesignMetrics object
```